# Timeline of a Protocol Foundation Run

This sequence follows Step 2 (Protocol Foundation) of the clinical-trial-protocol skill, a Claude Code skill in the anthropics/healthcare repository that saves its progress as waypoint files under `waypoints/`.

**Before the run.** Step 0 and Step 1 must come first. Without their waypoint files, Claude is told to report that a protocol cannot be drafted without previous phase data and to ask that the steps be run in order. A user may also decline the foundation, in which case nothing is written and the step stays available for later.

**On a repeat visit.** An existing `waypoints/02_protocol_foundation.md` triggers a warning that the phase seems complete. The user can move on to Phase 3, exit, or regenerate Phase 2 and overwrite the existing content.

**During the run.** Claude writes the title page and Sections 1-6. Alongside them it creates `waypoints/02_protocol_metadata.json`, about 1KB in size. That file holds the intervention ID and name, the version "1.0 Draft", the protocol date, study design, enrollment target, primary endpoint, duration in months, and the regulatory pathway, which is IDE (devices) or IND (drugs).

**At the end of the run.** A concise summary is displayed. It gives the intervention name, protocol version and date, the completion status of Step 2, the title page and completed sections, the size of the foundation file and a DRAFT disclaimer. It points to two next steps: review the foundation, then continue to Step 3 for intervention details in Sections 7-8.

**Afterward.** Step 2 confines itself to six sections so that its output stays within token limits. Subsequent phases append intervention details and operational content to this framework to complete the protocol.